A QA engineer is writing mock responses for a bookkeeping agent and needs fixtures for every way a reply can break off mid-block. She wonders what names to give the partial items.

The agent uses Resumable Messages, a beta feature of the Claude API, where a paused response shows its unfinished block in `incomplete_content`. Each item's type is `incomplete_` joined to the block's type, which gives six names:

- `incomplete_text`
- `incomplete_thinking`
- `incomplete_connector_text`
- `incomplete_tool_use`
- `incomplete_server_tool_use`
- `incomplete_mcp_tool_use`

Two more fixtures are worth adding. One uses an unrecognized type, because new types can be added and the agent's parser should survive them. The other has an empty `incomplete_content` list: `redacted_thinking` has no incomplete type, so a response that stops inside such a block leaves the list empty.